To see how an organization's connectors, skills and plugins were used on one day, the Claude API offers three GET calls under `/v1/organizations/analytics/`. Usage per connector comes from `connectors` (Get Connector Usage) and usage per skill from `skills` (Get Skill Usage), both paged by cursor. Install and invocation usage per plugin comes, with pagination, from `plugins`, named Get Plugin Usage.